**Q: I turned on Resumable Messages hoping it would save me from network drops. The connection died halfway through the very first request of a turn. Where's my token?**

There isn't one. Resumable Messages, a beta feature of the Claude Platform, delivers the resumption token only at the end of a response. When the connection on a turn's first request drops, you never reach that point, so the request can't be resumed. Use the error recovery approach for streaming messages in this case.

A dropped resuming request is another matter. That request already carries a token, so if its response never arrives you can send it again with the same token.